**A researcher that looks at the shared filesystem without changing it**

All agents in a Claude Managed Agents (beta) multiagent session share one container and filesystem, while each has the tools from its own config. A worker whose job is to gather findings can therefore be made read-only through its tool list. Switch off the `agent_toolset_20260401` tools with `default_config`, then re-enable exactly five: `read`, `glob` and `grep`, plus `web_fetch` and `web_search`. The Python value below goes into the `tools` list of the worker's `client.beta.agents.create` call.

```python
read_only_toolset = {
    "type": "agent_toolset_20260401",
    "default_config": {"enabled": False, "permission_policy": {"type": "auto"}},
    "configs": [
        {"name": "read", "enabled": True},
        {"name": "glob", "enabled": True},
        {"name": "grep", "enabled": True},
        {"name": "web_fetch", "enabled": True},
        {"name": "web_search", "enabled": True},
    ],
}
```